**Q: I want to follow the MCP "Build an MCP server" quickstart in C#. Which .NET version do I need, and how do I check what's on my machine?**

You need the .NET 10 SDK or higher. The C# version of the Model Context Protocol (MCP) weather server tutorial lists it as its system requirement, and it also expects you to be familiar with C#, with .NET 10 or higher, and with LLMs like Claude. If `dotnet` isn't installed yet, download it from the official Microsoft .NET website. Then confirm the installation from a terminal:

```bash
dotnet --version
```

A version number of 10 or above means you meet the requirement. Anything lower means you should install a newer SDK before creating the project.